**How much weight Zoom's Scribe blog posts carry**

Zoom's blog posts on AI Services and Scribe are useful for scenario framing, according to the Scribe samples validation in the Zoom plugin for Claude, but they are not authoritative documentation of the API surface. The reference says decisions about endpoints and request shapes should stay anchored to the AI Services docs and the API Hub inventory, not to the blog wording.